# Decision guide: does this Zoom Phone scope come without a suffix?

Zoom Phone granular OAuth scopes are strings of the form `phone:<action>:<resource>`, where the action is `read`, `write`, `update` or `delete`. The Zoom plugin's granular scopes reference (`skills/oauth/references/granular-scopes.md`, in the partner-built plugins of anthropics/knowledge-work-plugins) usually writes them with a trailing `:admin` or `:master`. Both suffixed variants are listed for every endpoint under Group Call Pickup, Groups, IVR, Inbound Blocked List and Line Keys. Some endpoints add a third form with no suffix, and these questions locate them.

**Is the endpoint about line keys?** Then all three forms are listed.
- Get line key position and settings information: `phone:read:line_keys`
- Batch update that information: `phone:update:line_keys`
- Delete a line key setting: `phone:delete:line_keys`

**Is it about an extension's inbound block rules?** These also come bare, with `:admin` and with `:master`.
- Add a rule: `phone:write:extension_inbound_block_rule`
- List rules: `phone:read:list_extension_inbound_block_rules`
- Delete a rule: `phone:delete:extension_inbound_block_rule`

**Is it about an account's inbound block rules?** Here a suffix is always shown, so `:admin` or `:master` follows each name.
- Add a rule: `phone:write:inbound_block_rule`
- List rules: `phone:read:list_inbound_block_rules`
- Update a rule: `phone:update:inbound_block_rule`
- Delete a rule: `phone:delete:inbound_block_rule`

For example, adding an account's rule is listed as `phone:write:inbound_block_rule:admin` and `phone:write:inbound_block_rule:master`, while adding an extension's rule can also be found as plain `phone:write:extension_inbound_block_rule`.